**Two tenants watching the same MCP event**

Suppose two tenants of one MCP server each register a webhook for `incident.created` with the arguments `{ "severity": "P1" }`. Their requests match in event name and arguments, yet the server holds two separate subscriptions. The reason is that a subscription is also identified by who asked and where it delivers, through `principal` and `delivery.url`. SEP-3415, the MCP Events Extension proposal created 2026-10-05, calls this property cross-tenant isolation.